When tool arguments must reach a Model Context Protocol (MCP) server exactly as written, the experimental `mcpdo` client has two verbatim options: one inline JSON object, or the `--tool-args-json` flag. Arguments can instead be given as `key:=value` positionals (for example `message:=hi`) or as `--tool-arg key=value` pairs, which follow the tool's input schema for typing. Mixing is not supported, because only one argument style is allowed in each `mcpdo tools/call` invocation.